# Questions and answers: when does a Claude API server tool need anything from you?

**Can a tool that Anthropic runs and a tool that I run share a request?**
Yes. List the server tool and the user-defined client tool in the same `tools` array:

```json
[
  {"type": "web_fetch_20250910", "name": "web_fetch", "max_uses": 5},
  {
    "name": "run_command",
    "description": "Run a shell command on this computer and return its output.",
    "input_schema": {
      "type": "object",
      "properties": {
        "command": {"type": "string", "description": "The command to run"}
      },
      "required": ["command"]
    }
  }
]
```

**Both tools are enabled, but the turn called only `web_fetch`. Do I owe a `tool_result`?**
No. A turn made up of server tool calls alone needs no client `tool_result` blocks. The server's own result blocks, such as `web_fetch_tool_result`, are normally in the response already.

**What if that server-only turn came back suspended?**
Send it again without changes. The `pause_turn` stop reason is one example: the API paused its server-side loop on a long-running turn. Pass the assistant content back as-is with the same tools. If the request enables Resumable Messages, which are in beta, continue the paused response with its resumption token.

**The paused response ends with a `server_tool_use` block that has no result. Is that a fault?**
It is an expected state. A `pause_turn` response can stop on a server call that has not yet run, and the API runs it at the start of your next request.

**Could a paused response also be waiting for `run_command` output?**
It could not. No client `tool_use` block is left waiting in a `pause_turn` response, which is why re-sending is enough. When `run_command` needs an answer, the stop reason is `tool_use`.